**Limiting and streaming an embedded agent**

Rafael is adding a code-review panel to his team's TypeScript web app. He needs to restrict what Claude can do, give it standing instructions and show its messages as they arrive. A colleague wants the same thing in a Python service.

The Agent SDK, the library that embeds Claude Code in an application, covers both. In TypeScript and in Python it exposes a `query` function and the same primitives as the Claude Code CLI. Rafael passes `query` a prompt plus options. The `allowedTools` option controls what Claude can do, a system prompt carries his standing instructions, and a permission mode can be set as well.

He then iterates over the messages that Claude streams back and handles them however the app needs, which for him means rendering each one in the panel.